At a game studio, Devon set up the engineers' laptops long ago so that they see only Code, the coding surface of Claude Desktop on 3P (third-party). The device profile does this with one line, `coworkTabEnabled` set to `false`, and nobody has touched it since.

That key is deprecated and accepted until December 17, 2026. If it is still present after that date, releases that follow 4.4212 and its hot fixes will ignore it, while earlier releases go on reading it. On the releases that ignore it, people who had only Code will get the Claude tab too, unless `desktopHome` is set to off. A device profile that holds nothing but settings past their deprecation date will also have no effect there, as if it were not installed.

To keep the Code-only setup, Devon sets `desktopHome` to off before the deadline.